# Code review: an MCP tunnel proxy config for Claude Enterprise

A teammate submitted this `config/mcp-proxy.yaml` for an MCP tunnel stack running on Docker Compose. The file configures `mcp-proxy`, and each entry under `routes` maps a route name to an internal server.

```yaml
listen_addr: ":8080"
log_level: info
shutdown_timeout: 30s
local_tunnel_client: true
tls:
  cert_file: /data/tls.crt
  key_file: /data/tls.key
routes:
  Docs_Server: http://docs-mcp.example.corp:8080/mcp
  search: https://10.0.12.7:9000
upstream:
  allowed_ips:
    - 10.0.0.0/8
```

**The first seven lines are fine.** The listen address, log level, 30-second shutdown timeout, and TLS file paths match the reference deployment. With `local_tunnel_client: true`, the proxy refuses any key in this file that it doesn't know, so check the spelling of each key you add.

**`Docs_Server` breaks two rules.** Names allow only lowercase letters, digits, and hyphens, so rename it to `docs`. Its URL must also end at the port, because the form is `scheme://host:port` without a path. Remove `/mcp`.

**`search` is missing a trust setting.** An `https://` route needs either `include_system_cas` or a mounted `ca_file` among the proxy settings.

**`allowed_ips` may be wider than necessary.** This setting protects against server-side request forgery. Find the addresses of the two servers and list the tightest ranges that include them.

**One question for the author:** do both servers require OAuth? A route may lead only to an MCP server that does, or to its authorization server if sign-in depends on it. Add a route for the authorization server if it is internal to the network or if its source-IP allowlist shuts Anthropic out.